Can a status line be streamed during Claude's reasoning under zero data retention (ZDR)? It can, subject to the restrictions that apply to Covered Models. The eligibility concerns calls to `/v1/messages` whose `thinking` settings include `display: "titles"`, sent with the `thinking-display-titles-2026-12-01` beta header. That combination turns on thinking titles, a beta feature of the Claude Messages API that is ZDR eligible but not HIPAA eligible.